**Questions and answers: the connector exists, but Claude Code isn't using it**

A connector is a remote MCP (Model Context Protocol) server attached to your claude.ai account. `claude mcp add --web <name> <url>` adds one from the terminal, given a claude.ai login and Claude Code v2.1.330 or later on Pro, Max, or Ultra, or v2.1.332 or later on Team or Enterprise.

*I already configured this server in Claude Code. Which one do my sessions use?*
Interactive sessions stick with the server in your Claude Code configuration. The command warns you with `MCP server has the same address` and then continues. Remove the configured server, or turn it off, if you want the connector used.

*The command says `Your claude.ai account already has a connector`. Did it fail?*
No, it continues. When claude.ai tells you that the address is already added, connect the existing connector in place of adding a new one.

*What do I do about `A connector at that address is on your claude.ai account, but Claude Code can't use it`?*
This message ends the command. Go to the project where you ran it, run `/mcp`, and turn the connector on. When the block comes from your MCP settings or your organization's policy, review `deniedMcpServers` and `allowedMcpServers`, or ask your administrator.

*The server needs no sign-in. Why are its tools missing?*
If the command printed `works without a sign-in, but claude.ai hasn't marked it as connected`, Claude Code won't load that connector's tools. Add the server to your Claude Code configuration with `claude mcp add --transport http`.

*How do I delete a connector I don't want?*
Remove it at claude.ai/customize/connectors. `claude mcp remove` can't remove a connector.